**`tools.mcp_toolset.mcp_server_name`**

`mcp_server_name` is the String attribute that tells an `mcp_toolset` entry which MCP server it configures. It belongs to the `anthropic_beta_agent` resource, which represents a Claude Managed Agents agent in the Anthropic Terraform provider. The value is 1-255 characters long and must match a server name from the agent's `mcp_servers` array, the list of MCP servers that the agent connects to. In the fragment below, `mcp_servers` has to contain a server named `example_server`.

```terraform
tools = [{ mcp_toolset = { mcp_server_name = "example_server" } }]
```